The verdict timeout and the failure handling setting work as a pair in Inference hooks for Claude Enterprise. The organization configures the timeout, 5 seconds by default, as the limit for its AI security server to return allow or deny. Failure handling takes over if the server runs past that limit, can't be reached or returns an error. Depending on the setting, the request is then blocked or allowed to proceed without inspection.